Next week's lecture on the immune response needs an illustration, and the instructor who teaches it has no drawing skills. He wonders whether a ready-made scientific layout exists, and what he can do if nothing matches his topic.

The BioRender connector for Claude gives him two routes. First, he can search BioRender's library of scientific templates from his Claude conversation and see whether one suits the lecture. Second, if no template fits, he can generate a custom figure with AI through the same connector.

BioRender's marketplace listing calls these generated figures "custom first-draft figures", so the instructor should treat the result as a starting version. Every item that the connector returns links back to BioRender, where he can open the draft and keep editing it before class.